**Q: What should a Claude-written spec.md look like? Is there a sample layout in the AI-native SDLC playbook?**

Claude Academy's playbook includes an example requirements and design spec for an insurer's claims portal. Its header names the originating `intent.md` (what was asked for), the status and the skills applied. Five sections follow. This is an abridged version:

```markdown
# Spec: claims status self-service
From: intent.md (J. Ortiz, claims operations). Status: ready for product owner review.
Skills applied: secure-api-review, brand-voice, portal-ux.

## Requirements
- R2. Status is one of four states: received, in review, approved, paid.

## Design
## How each constraint in the intent is met
## Open questions from the intent
## Areas of concern
```

Every area of concern names an owner, such as security or compliance. Requirements carry numbers (R1, R2 and so on) so that the plan and the review can cite them.